The Sent connector for Claude, which handles customer messaging over SMS, WhatsApp and RCS, sends template messages to one recipient or to many. The user can choose the channel, or leave the choice to smart routing. A send can be scheduled up to 30 days ahead. The connector's listing warns that messages go to real recipients, and it states that recipients who have opted out are blocked automatically.